**Getting server-sent events from a Claude Managed Agents session**

After posting a message to a session in the Claude Managed Agents beta, a developer working in a terminal may want status changes and agent output delivered as server-sent events (SSE). Appending `/stream` to the session's events path selects that format, and the cURL command is run with the `-N` flag:

```bash
curl -N https://api.anthropic.com/v1/sessions/$SESSION_ID/events/stream \
  -H "Content-Type: application/json" \
  -H "x-api-key: $ANTHROPIC_API_KEY" \
  -H "anthropic-version: 2026-10-21" \
  -H "anthropic-beta: managed-agents-2026-04-01"
```

All four headers are the common ones for Managed Agents requests. The streaming endpoint's full path is `/v1/sessions/$SESSION_ID/events/stream`.